cash-flow-snapshot, a forecasting skill in Anthropic's Small Business plugin, needs at least one data input: a ledger MCP (MYOB, NetSuite, QuickBooks, Xero or Zoho Books), a PayPal, Shopify, Square or Stripe MCP, or a file upload serving as a CSV fallback. It instructs Claude to pull from every live connector in one batch. When no connector is live and no file is attached, Claude is told to ask the user to connect one or upload an income/expense CSV. The output should note which inputs were used, because that affects how wide the confidence bands are.